**Q: Docling MCP shows "Verified" on its marketplace page. That's about the developer's identity being checked, right?**

Yes. In the Claude marketplace, the Docling MCP plugin's developer tier is Verified, and the page explains the tier this way: "Verified plugins come from developers whose identity Anthropic has verified." The developer in this case is the Docling team, which is credited as the maker of Docling MCP, an MCP server for document processing and analysis with remote API and local conversion support. So the label tells you that Anthropic has verified who the developer behind the plugin is.